`allowManagedDomainsOnly`, paired with `allowedDomains` under `sandbox.network` in Claude Code's `managed-settings.json`, fixes the sandbox network allowlist to the entries an organization chooses. The file below locks the allowlist to GitHub (`github.com`) and npm (`*.npmjs.org`). Any domains that developers add in their own settings are ignored.

```json
{
  "sandbox": {
    "network": {
      "allowManagedDomainsOnly": true,
      "allowedDomains": ["github.com", "*.npmjs.org"]
    }
  }
}
```